**Why "not `tool_use`" does not always mean the tools are done**

The simplest tool loop for the Claude Messages API keeps calling while `stop_reason` equals `tool_use` and treats the first other value as the finish. That exit test can fire while a tool call is still in progress, which is possible when the tools are async. Switching to Anthropic's SDK tool runner does not fix this, since it also has no async tool support. What covers the case is an async tool loop written for that purpose.